**Preserving Anthropic's access to the old S3 bucket during a move**

Your old Amazon S3 bucket still contains data when you migrate customer-owned storage for Enterprise Frontier Safeguards (EFS), a beta feature, so Anthropic has to keep reaching it. Repointing the current stack at a different bucket cuts off that access. For this reason, the first step of the migration is to build and connect the replacement bucket independently: give it a stack of its own in CloudFormation, or a folder of its own if you deploy with Terraform.